A test machine should receive new Claude Code managed settings (Claude Code's administrator policy) before any other machine does. After deploying there, the administrator of Claude Desktop on third-party (3P) opens a new Code session and watches for a policy status message. Claude Code can omit part of the policy even when nothing appears, so a silent session does not confirm that everything took effect. When a message does appear, the one to act on begins `Your organization's policy isn't fully applied`.